A solo general counsel named Tomasz gets a message from his CEO: "Can you pull together the contracts list for the buyer?" He has the corporate-legal plugin from Anthropic's claude-for-legal repository installed, but he does not remember what to type or what to hand over.

The command is the one for the material-contract-schedule skill:

```
/material-contract-schedule
```

It takes one of two things as its argument: the path to the purchase agreement, or the agreement's Material Contract definition pasted in directly. The skill needs that definition because it is the test for which contracts get listed. The skill is meant for requests such as "build the contracts schedule", "disclosure schedule", "schedule 3.X" or "material contracts list", and for drafting disclosure schedules in general.